A Message Batches API request on the Claude API supports most Messages API features. Vision, tools and caching are among those that work inside a batch, which is a set of requests processed asynchronously. Support is broad but not total: a batch request can't set `stream`, `speed`, `fallbacks` or `max_tokens: 0`, and it can't use async tools (the wait tool, or `status` on a `tool_result`).